With the company's encryption key unavailable since Friday, a developer at an orchestra scheduling app suggests deleting it and starting over, assuming Anthropic has queued the weekend's alerts.

Neither part holds for organization webhooks (beta on the Claude API) when the default workspace uses a customer-managed encryption key. Events that can't be delivered while Anthropic can't use the key are dropped and never sent later. Deleting the key in the key management service (KMS) makes the delivery and request failures permanent, and no further endpoint can be created.

Making the existing key usable again is the way out. Affected endpoints stay enabled, and deliveries resume at that point. The team then catches up by checking that each endpoint's `state` is `enabled` and reviewing the resources behind its events: listing and validating encryption keys, and checking `status.healthy` on buckets covered by the daily customer-owned storage check.